Remove User is a beta organization endpoint of the Claude API that takes a member out of the organization. A client calls it with the HTTP method `DELETE` on the path `/v1/organizations/users/{user_id}`, where `{user_id}` stands for the ID of the User being removed. When the removal succeeds, the endpoint answers with HTTP 200 and an object whose `type` is `"user_deleted"`.

```
DELETE /v1/organizations/users/{user_id}
```